The trade-off of push-based Claude ticket routing has two sides. Push-based means that the support ticket system sends webhook events to your routing service, which classifies each ticket's intent and routes it. On the favorable side, this design is more web-scalable than the pull-based alternative, where your code fetches tickets on a schedule. On the cost side, it needs you to expose a public endpoint.